A developer who needs to sort customer feedback by category, tags and sentiment wants the labels in a form that code can use. Sending a JSON schema with those fields in the Claude API request makes Claude answer in JSON of that shape. The feature that does this is structured outputs, and it applies to classifying feedback as well as other content.